**Knowing that a service account is in a workspace isn't enough for me. Where do I find what role it holds there?**

The role is in the same response as the membership. Each entry returned by the Claude API's beta List Workspaces For Service Account endpoint, `GET /v1/organizations/service_accounts/{service_account_id}/workspaces`, includes `workspace_role`, the service account's role in that particular workspace. An entry for a workspace where the account is an admin contains:

```json
"workspace_role": "workspace_admin"
```

Read it together with `workspace_id`, which identifies the workspace that the role applies to. Calling the endpoint takes an OAuth access token with the `org:admin` scope; Admin API keys are not accepted.